**Q: We set up our Claude agents and environments by hand. Can I define them in git and sync them instead?**

Yes. Version 1.30.0 of the `ant` CLI, announced September 3, 2026, adds the `ant apply` command for managing resources as code. It creates and updates five kinds of resource from files in your repository: agents, environments, skills, memory stores, and deployments.

The workflow has three steps. First, describe each resource in a file. Second, run the command:

```
ant apply
```

Third, read the plan that it prints and approve it. Because the command handles updates as well as creation, you can edit a file later and run it again to change the resource.